**The Operations Plugin: Structure and Purpose**

Among the plugins that Anthropic publishes in its GitHub repository anthropics/knowledge-work-plugins is one for business operations. The Operations plugin was designed primarily for Cowork, Anthropic's agentic desktop application, but it also works in Claude Code. Its subject areas are vendor management, process documentation, change management, capacity planning, compliance tracking and resource planning, and it is meant to work with any ops team.

The plugin has two kinds of components, which differ in who triggers them. Commands are explicit workflows that the user invokes by typing a slash command. There are six: `/vendor-review`, `/process-doc`, `/change-request`, `/capacity-plan`, `/status-report` and `/runbook`. Skills are domain knowledge that Claude draws on automatically when it is relevant, with no command typed. These also number six: `vendor-management`, `process-optimization`, `change-management`, `risk-assessment`, `compliance-tracking` and `resource-planning`.

No command or skill depends on an integration. Each one runs standalone on the context and details that the user supplies. Connecting tools through MCP (Model Context Protocol) connectors makes them, in the README's word, "supercharged." The README pairs each task with the tools that enhance it. Vendor reviews gain from procurement and knowledge base tools, while process documentation gains from the existing docs in a knowledge base. Change requests draw on ITSM (IT service management) and a project tracker, and capacity planning uses the workload data in a project tracker. Status reports pull from a project tracker, chat and calendar. Runbooks benefit from a knowledge base and ITSM.